### Printing a session's event log without opening a stream

Streaming is one way to follow a Claude Managed Agents session, and polling is another. To see which events a session has, a Python script asks for them in a request and loops over the result, reading each event's `type` and `id`. The events are found on the `.data` attribute of the returned object:

```python
events = client.beta.sessions.events.list(session_id=session.id)
seen = [(event.type, event.id) for event in events.data]
```

In the Anthropic SDK, the method behind this is `client.beta.sessions.events.list`.